A news-clipping service reaches Claude through several clouds and wants one error handler for the case where a subscriber's Anthropic-issued customer ID is bad. The developer needs to know where that error can occur and what it looks like.

The ID belongs to a user profile, the record that attributes requests to one end customer. Four services check it on every request:

- the Claude API
- Claude Platform on AWS
- Claude Models on Google Cloud (Anthropic managed)
- Microsoft Foundry deployments hosted on Anthropic

On each of them, a failed check returns HTTP `400` with the error type `invalid_request_error`, so the handler can start from that status and type. A malformed ID is one possible cause. Amazon Bedrock and Claude Models on Google Cloud (Google managed) aren't in this group, so look up how each checks the ID before reusing the handler there.